**Security briefing: two ways your prompt text can reach a bucket-holding customer**

Platform teams assessing Enterprise Frontier Safeguards (EFS) should examine two separate exposure paths when a customer holds the bucket: reading and inference.

**Path one: reading**

Three kinds of data are stored in the customer's bucket. Sealed Safety Data contains your prompts and instructions from that customer's traffic in encrypted form, and the customer's team can't read it. Transcripts, which are readable copies of prompts and responses, are open to the team. So are Safety Cases. Those two readable kinds show part of your text.

This path has limits. A Transcript arrives only for a request that leads to a Safety Case, so any other request produces none. On Claude Platform, Transcripts also leave out your system prompt and your output schemas. They do show user messages, including whatever text you add to them.

**Path two: inference**

The limits above don't close the second path. It opens when the same customer both holds the bucket and sends requests. Such a customer might infer text that you add to those requests, even when no Safety Case exists and therefore no Transcript was delivered. Your system prompt, tool definitions, and tool results are all included. Encryption as Sealed Safety Data stops the team from reading that data, but it doesn't rule out this inference.

**Recommended control**

Keep secrets out of all text that you add to requests. Moving a secret from a user message to the system prompt removes it from Transcripts on Claude Platform, yet the customer might still infer it.